Hana leads a customer support team whose troubleshooting guides and policy notes live in a shared wiki. New hires keep asking where answers are written down, and she wants the wiki searched along with chat and email.

The Enterprise Search plugin in anthropics/knowledge-work-plugins has a knowledge base category, written `~~knowledge base` in its files. Two servers are included for it: Notion and Guru. Confluence and Slite are listed as other options.

If Hana's guides are in Notion or Guru, the matching MCP server, the component that connects a tool to the plugin, is already pre-configured in `.mcp.json`. If they are in Slite, she would connect a server for it, since any MCP server in the category works. In either case the `~~knowledge base` placeholder stands for whichever tool she connects.